"Font Software" and "Original Version" are two defined terms in the SIL Open Font License 1.1, which Anthropic's anthropics/skills repository reproduces in THIRD_PARTY_NOTICES.md. Font Software is the set of files that the Copyright Holder(s) released under the license and clearly marked as such, and it may include source files, build scripts and documentation. Original Version is the collection of Font Software components as the Copyright Holder(s) distributed them.